A team deciding where to run its Claude API integration should rule out React Native and Jest's `"jsdom"` environment, since neither is supported at this time. Servers on Node.js need version 20 LTS or later, and that version must be non-EOL, meaning not past its end of life. Deno qualifies from v1.28.0, Bun from 1.0 and Nitro from v2.6. Cloudflare Workers and Vercel Edge Runtime are supported too. Tests need Jest 28 or greater set to the `"node"` environment. These are the runtime requirements of the Anthropic TypeScript SDK (`@anthropic-ai/sdk`).